**My MCP server uses `@modelcontextprotocol/sdk` 1.x. Which version of the MCP Apps package goes with it, and how do I know it installed?**

Install the `1.x` line of the MCP Apps SDK, the package for adding interactive UI to an MCP server used with Claude. That line is the one that pairs with the `1.x` MCP SDK:

```bash
npm install @modelcontextprotocol/ext-apps@^1
```

Confirm with `npm ls --depth=0`. In Claude's MCP Apps quickstart project, the list then shows three packages:

```text
mcp-quickstart@1.0.0 /path/to/mcp-quickstart
+-- @modelcontextprotocol/ext-apps@1.7.5
+-- @modelcontextprotocol/sdk@1.30.1
`-- zod@4.6.5
```

That quickstart was verified with `@modelcontextprotocol/ext-apps@1.7.5`. Run the install command from the project folder, which is `mcp-quickstart` if you are following the quickstart.